Questions such as "what's driving this dip?" or "show me this data as a funnel" are open-ended and ambiguous, and Anthropic's data team says most data consumers tend to ask this kind. Answering them takes knowledge of how an analyst would work with the data, beyond where the data sits. For that reason the team dropped its first plan for its Slack analytics agent built on Claude Tag, judging that it would yield correct numbers without useful insights. That plan was to supply only a "knowledge skill," a markdown file covering which tables to use and how the semantic layer is organized.